**Q: We have an internal service that should add and remove Zoom users and pull meeting reports by itself. Am I right that this is what the Zoom plugin's S2S OAuth guide is meant for?**

That is the scenario it targets. "Backend Automation with Server-to-Server OAuth," a guide in the partner-built Zoom plugin for Claude (repository anthropics/knowledge-work-plugins), is written for backend services that need account-wide access to the Zoom API and require no user interaction.

It names three kinds of work for such a service: automatically creating and managing meetings for an organization, generating meeting reports, and provisioning and deprovisioning users. Your service matches the second and third. Server-to-Server (S2S) OAuth supplies the machine-to-machine authentication behind all of them.